**Q: How does my API key reach the Cookbook's scheduled reviewer under cron? Is `ANTHROPIC_API_KEY=...` in a file enough?**

Only if the line starts with `export`. Cron begins with almost no environment and strips `PATH` to a minimum, so the job that runs `scheduled_review.py` (the Claude Cookbook's Python Claude Agent SDK reviewer) sources an environment file first:

```bash
# /srv/reviewer/reviewer.env, sourced by the cron job
export PATH=/usr/local/bin:$PATH
export ANTHROPIC_API_KEY=your_key_here
```

A plain `KEY=value` assignment sets a shell variable, and the Python process never inherits it. Set `PATH` to cover the directories that hold the binaries the job needs. The cron command loads the file with `. ./reviewer.env` after changing into `/srv/reviewer`. Restrict the file with `chmod 600` before the key goes in.